**I passed my existing `MessageCreateParams` object to `countTokens` and the Java compiler rejected it. Shouldn't that work?**

Token counting has a params type of its own in the Claude Java SDK: `com.anthropic.models.messages.MessageCountTokensParams`. Build one with `.model(...)` and `.addUserMessage(...)`, then pass it to `client.messages().countTokens(...)`:

```java
import com.anthropic.models.messages.MessageCountTokensParams;

long tokens = client.messages().countTokens(
    MessageCountTokensParams.builder()
        .model("claude-opus-5-6")
        .addUserMessage("Hello")
        .build()
).inputTokens();
```

This example counts the input tokens of a one-word message for Claude Opus 5.6. The `countTokens` call returns a result object, and `.inputTokens()` on that object gives the number as a `long`, so declare your variable with that type.